Investment and Funding and Expert Predictions are the last two parts, numbered 6 and 7, of the Trend Analysis Framework in the `/market-trends` slash command. The command belongs to the research-agent demo in anthropics/claude-agent-sdk-demos. Investment and Funding examines where money is flowing, VC trends and M&A activity. Expert Predictions draws on analyst forecasts, industry leader opinions and conference themes.